**Q: Do the feedback zips from Code sessions get cleared when we reset Claude Desktop on 3P? And can we stop users from creating them?**

A reset doesn't clear them. Feedback reports from Code sessions, which users of Claude Desktop 20.3155.0 or later on third-party (3P) save with **Send feedback** or `/feedback`, are zip files in `~/.claude/feedback-bundles/`. They stay after a reset unless you remove them separately, although Claude Code's own cleanup can delete older reports. For a session over SSH, the file sits on the remote host. To turn these reports off, set `disableNonessentialTelemetry` to `true`.